`jq -r` prints a string without its surrounding JSON quotes, which makes it suitable for showing text from a Claude Messages API response. Paired with `first(...)` and a `select` on `type == "text"`, it outputs the first text block in the `content` array. The reply is captured into a variable beforehand with `curl -s`.

```bash
response=$(curl -s https://api.anthropic.com/v1/messages \
  -H "Content-Type: application/json" \
  -H "x-api-key: $ANTHROPIC_API_KEY" \
  -H "anthropic-version: 2026-10-21" \
  -d '{"model":"claude-opus-5-6","max_tokens":16000,"messages":[{"role":"user","content":"Hello"}]}')

echo "$response" | jq -r 'first(.content[] | select(.type == "text")).text'
```